**I comment on decks by pressing the header's comment button and tabbing to an object. The same thing in a Claude doc only opens a list. What am I missing?**

Comment mode, where the next thing you choose gets a comment, belongs to Claude Slides decks and Claude Design designs. Claude Docs doesn't use it. In a doc, the comment button in the artifact panel's header has another job: it toggles the list of all comments, showing or hiding it. To add a comment in a doc, use the separate comment shortcut that Claude Docs has, which the Help Center article "Get started with Claude Docs" describes.